**Who may swap the sandbox's binaries in Claude Code**

A project's own settings can no longer replace the ripgrep binary that Claude Code's sandbox runs. When an override of a sandbox binary comes from server-managed settings, the managed settings approval dialog asks for approval, covering `sandbox.bwrapPath`, `sandbox.socatPath` and `sandbox.ripgrep`. Both rules date from Claude Code 2.1.232. Under them, only three sources remain valid for the ripgrep override (user, managed and `--settings` settings), and the key they use is `sandbox.ripgrep`.